An expired certificate still occupies a slot on a Claude Enterprise MCP tunnel until it's revoked, and the tunnel holds at most two certificate authorities (CAs). With both slots filled, ask first whether you're midway through a replacement in which setup didn't halt at that limit; if so, free nothing and carry on using your recorded old fingerprint. Failing that, check whether each CA serves its own cluster or first host, which calls for removing one install. Revoking an unused certificate handles everything else.